**What should my Inference hooks server return, and how long does it have?**

Reply with a verdict, a small JSON object, inside the verdict timeout that your Claude Enterprise organization configures. The default for that timeout is 5 seconds.

To let the request through, your AI security server (the HTTPS service evaluating governed requests) returns:

```json
{"action": "allow"}
```

Inference then continues as usual. A `deny` verdict has the opposite effect: the request is rejected. Put the reason for the rejection in the verdict's `deny_reason` field, and write it for the end user, because it is displayed to them as part of the blocked-by-policy message.